An engineering manager is drafting a short note that proposes a code-cleanup tool to his team. He expects someone to ask whether many people have actually installed it, and he wants a real number to put in the note.

For Code Simplifier, the number comes from the plugin's own listing in the Claude plugin marketplace on claude.com, which showed 346,763 installs. The figure appears beside the label "Installs," near a link for viewing the plugin's source. It is the count displayed when the listing was read, so the manager should report it as what the listing showed at that point.

His note can pair the count with the listing's one-line description of the plugin: "Agent that simplifies and refines code for clarity, consistency, and maintainability while preserving functionality."